If converting a Model Context Protocol (MCP) resource into message content fails because of its MIME type, the resource still has another route in the Anthropic TypeScript SDK. The failure appears as an `UnsupportedMCPValueError` from the beta helper `mcpResourceToContent()`. The alternative is to convert the resource to a file and upload it, since the file converter takes every MIME type. Read the resource through a connected MCP client (`mcpClient`), then hand it to `mcpResourceToFile()`, a beta helper exported by `@anthropic-ai/sdk/helpers/beta/mcp`:

```typescript
const anthropic = new Anthropic();

const fileResource = await mcpClient.readResource({ uri: "file:///path/to/data.json" });
await anthropic.files.upload({ file: mcpResourceToFile(fileResource) });
```